Applications on the Claude API or on Claude Models on Google Cloud (Anthropic managed) can have a refused request retried on a different model without making a second call. Both platforms offer this capability, called server-side fallback, in beta. Because it is a beta feature, a request turns it on with a beta header, and the exact value to send is `server-side-fallback-2026-07-01`.